After every function result, a job-matching bot appends a short note such as "Please summarize this for the candidate." A request with that note fails with a 400 when Claude has asked for a web search alongside the bot's own function.

In the Claude Messages API, that mixed `tool_use` response leaves the server tool waiting until the results of the client tools (those your code runs) arrive. Text or other content placed after the `tool_result` blocks ends Claude's turn while the server tool is still waiting, so the API returns a 400 `invalid_request_error`.

For web search, the error includes "was found without a corresponding `web_search_tool_result` block", and the name differs for other server tools. With programmatic tool calling, where code in the `code_execution` tool makes the call, the error includes "only tool_result blocks are allowed". Remove the note so that the user message holds only `tool_result` blocks.